**`review-responses/` and the path above it**

`review-responses/` is the folder where Anthropic reads a customer's responses to Safety Cases in Enterprise Frontier Safeguards (EFS) on Claude Platform. In a Google Cloud Storage bucket that the customer holds, it sits under `<organization ID>/<user profile ID>/`. The shorter `<organization ID>/` prefix shown on other EFS pages doesn't apply to such a bucket. The longer prefix also covers `safeguards-data/slab/` and the access that the customer grants reviewers.